**Which token the Bedrock proxy receives**

Unless configured otherwise, Claude Desktop on 3P (2.7032.0 or later) sends the user's OIDC ID token to the proxy in front of Amazon Bedrock under identity provider sign-in. The proxy is responsible for confirming that the `aud` value in that token is the organization's `clientId`. Some proxies validate OAuth access tokens instead. For those, the administrator edits `inferenceIdpOidc` and sets two fields, `bearerTokenType` and `scopes`.